**`permissions.blockReadsExemptPaths`**

`permissions.blockReadsExemptPaths` joined the `Settings` type of the Claude Agent SDK for TypeScript in version 0.3.316. It holds paths that `blockReadsOutsideWorkingDirectories` lets through, and listing a path there does not turn it into a working directory. Only two places are read for this setting: `--settings` and the settings that the host sends.